Match recaps for a regional football league are written through the Claude API, each request opening with the same roster and style sheet. The developer verified weeks ago that this opening was being reused cheaply. Now, with a scored test in hand, he tries a different Claude model to lower costs and plans to skip the verification.

He should repeat it. The Claude prompt cache is per-model, so a healthy result on one model does not settle the question for another. A cost-reduction search therefore re-runs the caching health check after every model decision, just as it does after every effort decision.

The check has three parts: cache breakpoints are set, the cached prefix contains no dynamic content, and `cache_read_input_tokens` is nonzero in responses. It matters because invalidation is silent, and a broken cache would make the new model's cost figure inaccurate.